**My Claude in Chrome still has the classic side panel. Which setting should I use before letting it clear out files in Google Drive?**

Pick "Ask before acting" and avoid "Act without asking." In the classic side panel of the Claude in Chrome extension, that is the safer choice for work such as deleting duplicate Google Drive files. When Claude presents its plan, read it through before you approve it. It also helps to have Claude send the files to the trash, leaving the emptying of the trash to you, and to review the list of files flagged for deletion before you ask for any removal.